**Our auth server runs on Kubernetes. How does it prove that it's our OAuth app when people sign up with Claude from our connector?**

If your Claude Console OAuth app is a confidential client, your authorization server must have some way to authenticate as that app. Client assertions from Kubernetes are one option. Client assertions from AWS or Google Cloud also work, as does a client secret.

Having the credential is half of the job. The app's client authentication also has to be set up so that it accepts your authorization server too, which is a step to check even when the app already serves sign-in for your product. Signing in with Claude is a Beta Service, so these details can change during the beta.